`org_security_control_attestation_updated` activities in the Activity Feed of Anthropic's Compliance API carry no comment text from a Security posture attestation, and no mark that a comment exists. They also do not state whether the control is automatic, manual, or information-only. A comment can be changed only through a new save, and the feed records that save just as it records any other save with the same value.